A recruiting tool built on Claude reads uploaded résumés, interview transcripts and candidates' portfolio pages. It has no chat box, so the developer figured that nobody outside the team could instruct Claude. Then a tester planted a line in a résumé telling Claude to ignore its task, and asked whether the design accounts for that.

Files, transcripts, and web pages can all carry hidden instructions. Anthropic's guidance covers this under indirect prompt injection. Protecting against it is one of the guardrails that limit instructions in a non-promptable offering, which is an offering with limits that the product enforces.

The developer has two things to do. One is to follow Anthropic's guidance on indirect prompt injection. The other is to connect only the tools and data the task needs, so a résumé-scoring step shouldn't have an email tool or unrelated company records attached.